Reviewing Meta ad-set audiences, Advantage+ controls and the breakdown by placement is handled by a dedicated skill in Facebook Ads Optimizer - Automations.app, a plugin listed in the Claude marketplace. This analysis leaves campaigns as they are and stops short of suggesting sensitive targeting. The skill is named facebook-ads-audience-placements.